# Archive or delete? Retiring a Managed Agents environment in Go

In Claude Managed Agents, each session is created with the ID of an environment. When an environment is no longer wanted, the Anthropic Go SDK offers two beta calls with different conditions.

**Choose archive when sessions still use the environment.** An archived environment becomes read-only, and the sessions that already exist carry on.

```go
_, err = client.Beta.Environments.Archive(ctx, environment.ID, anthropic.BetaEnvironmentArchiveParams{})
```

**Choose delete when no session references the environment.** Deletion is allowed only under that condition.

```go
_, err = client.Beta.Environments.Delete(ctx, environment.ID, anthropic.BetaEnvironmentDeleteParams{})
```

**Look before acting.** `List` returns the environments, and `Get` retrieves a single one by ID. Both take an empty params struct in the basic case.

```go
environments, err := client.Beta.Environments.List(ctx, anthropic.BetaEnvironmentListParams{})
env, err := client.Beta.Environments.Get(ctx, environment.ID, anthropic.BetaEnvironmentGetParams{})
```

**Remove a session separately.** Sessions have their own delete method under `client.Beta.Sessions`, which takes the session ID.

```go
_, err = client.Beta.Sessions.Delete(ctx, session.ID, anthropic.BetaSessionDeleteParams{})
```

As an illustration, suppose a team is replacing `my-dev-env` with a newly configured environment while several sessions are still working in the old one. Deleting `my-dev-env` is not possible, because those sessions reference it. Archiving fits: the environment is frozen as read-only and the work in progress continues. A different environment that was created by mistake and never given to any session meets the condition for `Delete`. Each call above returns an error value that the program should check before moving on.